**How much does one Claude Code Review cost? I can't find a per-review price.**

There isn't one. Claude Code Review, which reviews pull requests, has no flat price per review. Your organization's total comes from two things: what each review costs and how many reviews run.

Four factors push the cost of a single review up or down: the review level you choose, how large the change is, how complex the surrounding code is, and how many candidate issues have to be verified. Two pull requests in the same repository can therefore cost different amounts. The number of reviews is controlled separately, by each repository's **Review runs** setting, which determines how often a review is triggered.